`legal_research_check_deep_research_status` is the MCP tool that Claude is told to poll while a Westlaw Deep Research run is in progress. The `cocounsel-legal:deep-research` skill in the CoCounsel Legal plugin gives the call as:

```
legal_research_check_deep_research_status(conversation_id)
```

Here `conversation_id` is the identifier returned when the research was started. Claude is to keep polling until the response's `is_terminal` value is true. The skill requires a Bash `sleep` between polls every time, and it forbids calling the status check back-to-back without sleeping.